**Inheritance of auto mode allow rules**

Auto mode allow rules in Claude Tag, which pre-approve actions so the permission checker doesn't stop them, are inherited downward. Rules set on a workspace or on the **Slack** page (the organization-wide root) carry to the channels beneath, the way custom instructions stack. A channel's own rules are added to the inherited ones and never replace them. Placing a rule on a single channel's scope pre-approves the action there and changes no other channel.